**Q: Can Anthropic's side rely on the same claims regardless of whether the caller runs on a VM or in an AKS cluster?**

For the issuer and the identity, yes. Azure offers two routes into Workload Identity Federation with the Claude API: a managed identity (VMs, VM Scale Sets, App Service, Functions, Container Apps) and Entra Workload Identity on Azure Kubernetes Service (AKS). On either route, the JSON Web Token that the workload hands to Anthropic names your tenant-specific Microsoft Entra issuer, and it carries the managed identity's object ID twice, once as `sub` and once as `oid`.

What changes between a VM and an AKS cluster is only the way the workload obtains that token.